**I'm new to the Notion plugin for Claude Code. I assumed Knowledge Capture is the skill I'd use for my meeting notes. Did I get that right?**

Not quite. Meeting notes have their own skill in the Notion plugin for Claude Code: Meeting Intelligence is the one meant for processing them. Knowledge Capture has a different job, which is organizing information. Both belong to the set of four specialized skills that the plugin includes from the Notion Cookbook, alongside Research Documentation and Spec to Implementation. For notes from a meeting, then, Meeting Intelligence is the match.